`npm install @anthropic-ai/bedrock-sdk@0` sets up the Anthropic TypeScript SDK for Claude on Amazon Bedrock's `bedrock-runtime` endpoint. Major version 0 is the last one before API version `2026-10-21`, a version that Claude models numbered 4.6 or lower do not support on Bedrock. Anthropic's example for listing available models depends on AWS's Bedrock client as well, which is the second install shown here.

```bash
npm install @anthropic-ai/bedrock-sdk@0
npm install @aws-sdk/client-bedrock
```